"AI Fluency for creative work" is a course offered on Claude Academy. It closes with one assessment, labeled "Course quiz" and numbered Quiz 1 of 1, so it is the only quiz in the course. Claude Academy lists the quiz at 6 minutes. After the quiz, the next item in the course is the completion badge, and both items sit in the final part of the course, titled "Conclusion and badge".